Claude Fable 5.2's adaptive thinking lets the model decide how much to think, and it runs on every request to `claude-fable-5-2`. It is always on and cannot be disabled. The model has no other thinking mode: extended thinking, the manual `budget_tokens` mode, belongs to earlier models. What a developer can adjust is the depth of the thinking, and that adjustment is made through the effort parameter, which defaults to `high` for this model on the Claude API.